Analytics chat on Claude's Enterprise plan is scoped to your organization's usage data and handles analytics questions only. If you ask something unrelated, Claude will suggest starting a regular conversation instead. Web search, file uploads, and connectors aren't available in analytics chat, although you can ask it which connectors the organization is using.